After a first round of customizing a Claude plugin, some of its skills may still hold template content that doesn't yet reflect your team's tools or standards. Claude can point out what remains generic. Begin a new customize session for that plugin and put this question to Claude:

```
what placeholders are left in this plugin?
```